**Per-member figures without conversation content in Claude for Government**

Seeing how much each person used Claude is a different thing from seeing what they wrote. In Claude for Government, an organization can retrieve token usage and estimated cost member by member, with names and email addresses attached, yet the same responses carry no conversations, no files, and none of the text that users enter into Claude. The read-only interface that works this way is the Analytics API, which is in beta.